`after_id` and `before_id` carry pagination cursors on the Claude Platform Compliance API endpoints that define them, such as the Activity Feed and the chat endpoints. A cursor is an opaque string, meaning the client passes it back as received. Take the value from the `first_id` or `last_id` field of the previous page, and stop paging once `has_more` is `false`. Do not build a cursor out of an object's ID.